**During last month's database failure our lead responder was close to hitting her Claude spend cap. Is there a pattern for handling that in Claude Enterprise without leaving caps high forever?**

Yes, the Spend Limits API supports a temporary raise tied to the incident's lifetime. Lift the responder's cap when the incident starts so she has room to work, then roll it back after the incident closes. Let your incident management system gate the raise: for example, require a live incident ID and check that the member is assigned to it before any cap changes. Record her current cap first so the rollback has a value to restore. You'll need a Claude Enterprise organization and an Enterprise Admin API key, with `read:spend_limits` for reading the cap and `write:spend_limits` for changing it.